**Why a collector gets only counters from the Claude apps gateway**

A collector newly added to the Claude apps gateway receives aggregate counters such as token counts, cost, and session counts, and nothing else until someone opts it in. The other two signals differ in sensitivity: they can cover anything Claude Code does on a developer's machine, including complete Bash commands, tool inputs, and file paths. Before sending that to a backend, check that its access controls and retention policy suit the data. The opt-in is made separately for each entry in `telemetry.forward_to`, through the `logs` and `traces` keys that sit beside `metrics`.